Claude for Legal has several default connectors that belong to a single plugin, according to CONNECTORS.md in anthropics/claude-for-legal. Box ships in the default `.mcp.json` of corporate-legal. Ironclad and DocuSign / DocuSign CLM ship with commercial-legal. Everlaw, Trellis and Aurora ship with litigation-legal. Lawve AI ships with legal-builder-hub, and Linear, Atlassian (Jira) and Asana ship with product-legal.